**Q: I cloned anthropics/claude-agent-sdk-demos and I'm poking around the email-agent folder. What's `database/migrations` for? Is that where the emails live?**

No, the emails are in an SQLite file, `database/emails.db`. The `database/migrations` directory in the email-agent demo holds SQL migration files, which are scripts that evolve the schema of that email database. A migration is a `.sql` file you run against the database to change its structure.

One example is `add-imap-uid.sql`, dated 2025-10-28, which added an `imap_uid` column to the `emails` table. You apply a file from that directory with the SQLite CLI, with an inline Bun script, or from TypeScript. The demo's migrations are additive and don't delete data.